**Q: I'm new to grant writing. If Claude is drafting with the grant-rfp-writer skill and we can't back up a number, what is supposed to go in the draft?**

A placeholder goes in, not a guess. In the example given by grant-rfp-writer, a skill in Anthropic's small-business plugin, Claude marks the gap and asks for the exact number and its source:

```
[NEEDS DIRECTOR] Section 2 — need the exact annual served count and the
reading advancement figure with its source. The 2024 proposal said "over
400" with no citation; this solicitation asks for documented outcomes.
```

Once the question is answered, the claim is written with the exact figure and a citation of where it came from. The example's finished text gives 380 students annually and a 71% reading figure, cited to "internal pre/post assessment, 2024 program year".